Identifiers from Office are added to usage events in Claude for M365, Anthropic's add-ins for Office apps, when the user is signed in to Office. There are three: the Entra ID tenant ID, the domain of the user's email address, and the hash that chat history is keyed to. The hash is unsalted, which means anyone who knows the user's Entra ID object ID can match it. Usage events go to Anthropic's server at `pivot.claude.ai`.